**Which wins in Anthropic's Terraform provider: an exported key or a profile?**

The exported value wins, and no warning tells you so. When `ANTHROPIC_API_KEY` or `ANTHROPIC_AUTH_TOKEN` is exported, the beta provider uses it on the Claude API ahead of every profile, whether that profile came from `ant auth login` or was selected with `ANTHROPIC_PROFILE`. The one exception is a provider block that sets `profile` itself:

```hcl
provider "anthropic" {
  organization_id = var.organization_id
  profile         = "default"
}
```

If Terraform seems to act with the wrong credential, look for those two variables first. Then either unset them or name the profile in the block. The Terraform provider docs list the full credential lookup order.